"Where do I tell the agent about Excel files and our forecasting playbook?" asks an engineer on a subscription-box company's revenue tool, written in TypeScript. So far the playbook has been appended to each user message.

The place is the agent definition in Claude Managed Agents. Skills are filesystem-based packages of workflows and best practices that load on demand, so the playbook no longer needs repeating once it exists as a custom skill made with the Skills API. The TypeScript SDK takes a `skills` array in `client.beta.agents.create` (beta `managed-agents-2026-04-01`):

```ts
const agent = await client.beta.agents.create(
  {
    name: "Financial Agent",
    model: "claude-opus-5-6",
    system: "You are a financial analysis agent.",
    skills: [
      { type: "anthropic", skill_id: "xlsx" },
      { type: "custom", skill_id: "skill_abc123", version: "latest" },
    ],
  }
);
```

Here `xlsx` is Anthropic's pre-built Excel skill, referenced by name, while `skill_abc123` stands for the playbook's ID from the Skills API.